**Does "Always awake" make Claude reply more aggressively than "Respond automatically"? I've assumed it means answering everything.**

It doesn't mean that. Both are options of **How Claude participates**, the per-channel Claude Tag setting that controls when Claude replies in a Slack channel, and they handle replies identically. Under **Respond automatically**, which is the default, Claude may reply to a message when it judges that the message warrants a reply. **Always awake** replies in that same way.

The difference is in reading. Under **Respond automatically**, Claude can stop reading the channel. With **Always awake**, Claude keeps reading the channel no matter how quiet or how busy it gets. Pick it when you want Claude to keep following the channel, not when you want an answer to every post.